**The step between one beta turn and the next**

After `client.Beta.Messages.Create` returns, a C# chat loop has to append the reply to its history before calling the Claude API again. The append should preserve any thinking and compaction blocks in that reply, and carrying each block over as JSON does so. With the Anthropic C# SDK, a LINQ `Select` reads `b.Json` from each `BetaContentBlock`, builds a `BetaContentBlockParam` from it, and `ToList()` collects the results as the content of a `BetaAssistantMessageParam`.

```csharp
var blocks = resp.Content
    .Select(b => new BetaContentBlockParam(b.Json))
    .ToList();

messages.Add(new BetaAssistantMessageParam { Content = blocks });
```